**`ANTHROPIC_FOUNDRY_AUTH_TOKEN`**

`ANTHROPIC_FOUNDRY_AUTH_TOKEN` is the bearer-token option for Claude Code when it reaches Microsoft Foundry through an LLM gateway, the proxy an organization runs in front of the model provider. Claude Code sends its value as the `Authorization: Bearer` header. It is an alternative to `ANTHROPIC_FOUNDRY_API_KEY`, whose value goes out as `x-api-key`, and it takes precedence over that variable when both are set.

```bash
export ANTHROPIC_FOUNDRY_BASE_URL=https://llm-gateway.example.com/foundry
export ANTHROPIC_FOUNDRY_AUTH_TOKEN=your-gateway-token
export CLAUDE_CODE_USE_FOUNDRY=1
```